Consider three uploads to claude.ai at a Claude Enterprise organization that gets the beta Microsoft Purview label feature: a 45 MiB PDF, a damaged Excel workbook, and a photo. The Compliance API describes each differently in `purview_sensitivity_labels.type`. The PDF is over the 30 MiB threshold, so it yields `not_checked`, the value also used for an unfinished read. The damaged workbook can yield `unreadable`, as password-protected and older-format Office files can. Images aren't read for labels, so the photo gets `not_applicable`.